**Q: Claude Code says "Blocked by auto mode" on various things, like our package registry and the odd one-time cleanup. What's the proper fix for each?**

Unless the text reports a problem with the classifier itself, a `Blocked by auto mode` line means that auto mode's classifier judged the call unsafe. Choose the fix by what you need:

- **A destination Claude needs throughout the task**, such as a package registry, an internal domain, or a repository host: add it to `autoMode.environment`, the setting that tells the classifier which infrastructure you trust.
- **A command you want allowed from now on**: add an `allow` rule.
- **A one-off action you did intend**, like that cleanup: state the intent in your next message and let Claude retry.